The Claude Academy course AI Fluency for K-12 Educators draws on research carried out with pK–12 educators. That research looked at three things regarding AI adoption: what educators actually need, what concerns them, and what they aspire to. The course itself is a joint result of work by Anthropic and Teach For America.